`@anthropic-ai/sdk/helpers/beta/toolsets` exports `BetaToolsetCallContext`, the type of the `ctx` argument when a TypeScript driver for Anthropic's beta browser toolset overrides `execute`. The other two argument types live elsewhere, in `@anthropic-ai/sdk/resources/beta`. `BetaBrowserMemberName` types `name`, the member (browser operation) being called, and `BetaBrowserMemberInput` types `input`.

```typescript
import type { BetaToolsetCallContext } from "@anthropic-ai/sdk/helpers/beta/toolsets";
import type {
  BetaBrowserMemberInput,
  BetaBrowserMemberName
} from "@anthropic-ai/sdk/resources/beta";
```